`HTTPXClientInstrumentor`, OpenTelemetry's instrumentation for `httpx`, records requests by patching that module, and Sentry's `httpx` integration does likewise. Under the `anthropic` Python SDK 1.x, whose HTTP layer is the `httpx2` fork, neither one sees the SDK's requests unless `httpx` is aliased first. The application places the alias at the top of its entry point, above the import of the instrumentation library and above any `import httpx`:

```python
# first lines of the entry point
import httpx2

httpx2.alias_httpx()

# tracing / APM instrumentation imports come after this point
```